**Q: I named an MCP server `workspace`, and Claude Code now skips it with a warning. What did I do wrong?**

The name is the problem. On May 4, 2026, Claude Code 2.1.128 made `workspace` a reserved MCP (Model Context Protocol) server name. Existing servers with that name aren't exempt: Claude Code skips them and shows a warning. So a configuration that loaded on an earlier version can stop loading after an update with no edit on your side. Rename the server in your MCP configuration to something else, such as `team-workspace`, and then run `/mcp` to check that it connects.